# How to find a company's latest earnings release, following the earnings-analysis workflow

The earnings-analysis skill, part of the earnings-reviewer plugin in Anthropic's anthropics/financial-services repository, gives Claude four mandatory steps for locating the most recent earnings release. They run in this order.

**1. Record today's date.** Write it out explicitly as month, day and year, so that any release found later can be measured against it.

**2. Search for "latest earnings."** The workflow suggests web queries such as these, with the bracketed parts filled in:

```
[Company name] latest earnings results
[Company name] most recent quarterly earnings
[Ticker symbol] earnings latest quarter
```

The company's investor relations (IR) site is the other route. Go to `investor.[company].com` or `[company].com/investors`, open the "Press Releases," "News" or "Earnings" section, and sort by date to find the most recent release. When the IR site is unclear, fall back on web search, or look the company up on SEC EDGAR and check the date of its most recent 10-Q (quarterly) or 10-K (annual) filing.

**3. Verify the release date.** Calculate whether the release falls within the last 3 months of today's date. A release inside that window lets the work continue. An older one counts as the wrong quarter, and the instruction is to search again for something more recent rather than proceed.

**4. Identify the quarter.** Read the title or headline to learn which quarter is reported, whether Q1, Q2, Q3, Q4 or a fiscal quarter, and read the release date printed on the document itself. Both the quarter name and the date should be recent.